**Q: First syncs can be slow, so I'd like to kick off `/design-sync` in a cloud session, or through `claude remote-control`. Does that work?**

Neither one works. Claude Code's `/design-sync`, which publishes a React design system's components to claude.ai as a Design System artifact, needs a local session. Cloud sessions and `claude remote-control` sessions can't sync to an artifact.

A local session isn't enough by itself: artifacts, the pages Claude Code publishes to claude.ai, must also be available for your plan and sign-in. They're offered on Pro, Max, Ultra, Team, and Enterprise plans. If a sync already failed for this reason, start a new local session in the repository and run `/design-sync` there.